Keisha keeps a spreadsheet of connectors that her retail company has closed to staff requests, listed by their everyday names. She wants to reopen one through the Claude API and is unsure what value goes at the end of the URL.

The Delete Connector Request Block endpoint, in the beta Connectors API for Claude Enterprise organizations, removes the block that keeps members from asking for a connector. It takes one path parameter:

```
DELETE /v1/organizations/connector_request_blocks/{directory_connector_id}
```

`directory_connector_id` is a string holding the ID of the connector's listing in the connector directory, and it starts with the prefix `mcpd_`. The same value appears as `directory_connector.id` on Connector Requests and on Connector Request Blocks, so Keisha can copy it from either kind of object. She adds a column to her spreadsheet for the `mcpd_` ID and puts that value in the path.